**Automatic omission of the resource parameter**

Starting with version 20.24353.0, Claude Desktop drops the OAuth `resource` parameter without being told to for three Microsoft hosts used as managed MCP servers. They are `mcp.management.azure.com`, `api.fabric.microsoft.com`, and `mcp.dev.azure.com` followed by the organization's path. This happens only when the entry already satisfies what **Omit resource parameter** demands: a client ID, a qualifying scope, and a tenant ID, single issuer or URL pair. Administrators may therefore leave that setting unset. Switching it explicitly to **Off** (`false`) makes the parameter go out, and Microsoft Entra ID turns the sign-in down.